Regex-based tool search on the Claude API is declared from Go with one struct and one field that must be set. Unlike most Anthropic-defined tools, where an empty literal is enough, this tool expects its type to be stated explicitly. In the Anthropic Go SDK the struct is `ToolSearchToolRegex20251119Param`, written as shown below and then wrapped in a `ToolUnionParam` through its matching `Of*` field.

```go
anthropic.ToolSearchToolRegex20251119Param{Type: anthropic.ToolSearchToolRegex20251119TypeToolSearchToolRegex20251119}
```